**Instagram Reels Skills - Automations.app: an overview**

Instagram Reels Skills - Automations.app is a plugin listed in the Claude marketplace. It bundles 12 skills for making Instagram Reels, and its listing describes all of them as instruction-only. The subjects they cover are concepts, hooks, scripts, storyboards, pacing, captions, covers, accessible editing, production briefs, series, Insights analysis and creative tests.

Three of the skills show how the plugin divides the work of a single video.

The skill `reels-concept-angles` deals with the idea. It accepts a product, an audience insight or an editorial brief as its starting material and turns it into distinct Reels concepts. Each concept comes with a visible payoff, proof and production constraints.

Wording that accompanies the video belongs to `reels-caption-cta`, where CTA stands for call to action. According to the listing, this skill drafts authentic captions, relevant discovery context and a single feasible next action. That action has to be consistent with the actual video, so the caption asks for one thing that matches what the viewer has watched.

For the transfer to editing there is `reels-editor-handoff`. It compiles the approved Reel script, shot list, assets, captions, sound, exports and acceptance tests into a practical editing handoff. Its job is to gather approved material in one place, whereas the concept skill begins from a product, insight or brief and produces ideas.